Code that expects a string for a session's state can break during an agent pause on a self-hosted Claude Managed Agents server. Sessions that haven't ended report an object instead, shaped like the one on the agent. Reading it can raise an error in the C#, Java, PHP, Ruby, and Rust SDKs. The field concerned is the session's `status`, spelled `Status` in C# and Go.